Tool definitions count as input tokens on the Claude API, and they are counted again on every turn for as long as they stay attached to the request. A few MCP servers are enough to bring hundreds of definitions along. Anthropic measured the effect on an earlier Claude model by giving an issue-triage agent, which had two tools of its own, a growing catalog of real definitions from public MCP servers. With everything loaded, run cost tracked the schema tokens per request and went from $0.55 to $1.02 at 502 tools.